Dana, a security analyst at a transportation agency, asks administrators to email her whenever they change someone's role or assign a seat, and she types each note into Splunk by hand. The notes arrive late, and some never arrive.

Her agency uses Claude for Government, and its Compliance API replaces that routine. The Compliance API is a read-only HTTP endpoint that gives security tools a continuous feed of audit events about administrative activity across the organization, including sign-ins, role changes, key creations and seat assignments. Dana sets up a scheduled job that polls the endpoint and forwards each event to her SIEM, the security event platform where her team already searches logs. Splunk and Microsoft Sentinel are both examples of such a destination, and a log management system can receive the stream as well.